**As I understand it, the EFS roles in my AWS account trust Anthropic's whole account, so any principal there could use them. Correct?**

The trust is narrower than that. Each IAM role for Enterprise Frontier Safeguards (EFS, in beta) customer-owned storage on Amazon S3 trusts only roles in Anthropic's AWS account, `804820989669`, whose names start with `anthropic-storage-broker-`. The `review` role is the exception on naming: it trusts names starting with `anthropic-review-broker-`.

Three more conditions apply to the caller. It must be in Anthropic's AWS organization, it must present your external ID, and it must present a source identity from that role's permitted set. To read the complete policy for each role, open the setup file that you got from the Claude Console.